**Where are my project's scheduled task runs?**

*A Claude Code scheduled task in our new-style project runs in its own session, yet the plain Compliance API remote session listing never shows it.*

The unfiltered list leaves those out: runs of a project's Claude Code scheduled tasks that have a session of their own don't appear without a project filter. Add `project_ids[]` to `GET /v1/compliance/apps/sessions/remote` (Claude Enterprise, projects in the new projects experience only).

With the filter, runs that happen inside the project conversation or one of its threads are returned. Runs with a separate session can be returned too, provided they started on or after November 24, 2026.